"Design for breach" is a recommendation in Anthropic's guidance "Preparing your security program for AI-accelerated offense." It holds that attackers will try to get a foothold somewhere, so defenders need to limit what can be reached from there. Anthropic warns that mitigations built on friction rather than a hard barrier, such as extra pivot hops, rate limits, non-standard ports and SMS-based MFA, are much less effective against an adversary able to grind through tedious steps. It favors hardware-bound credentials, expiring tokens, and network paths that do not exist, which hold even against unlimited patience.